Enabling `Subsystem sftp` in `sshd_config` and reloading the SSH server is the fix for a host whose Claude Desktop SSH remote session displays the words "turn on SFTP". A different case calls for diagnosis first: running `sftp` against that same host from a terminal on the user's device reveals what blocks the service, and the cause is then repaired on the host. That step answers the wording "see why SFTP doesn't start". Both phrases come from the second sentence of the notice about features being off, and either fix is followed by restarting the app and opening a new session.